**Q: I'm new to Claude Code. If I want my own command like `/review`, where does it live, and how does it get its name?**

It lives in a Markdown file under `.claude/commands/`, and you invoke it by the file's name. The command-development skill of the plugin-dev plugin, in the GitHub repository anthropics/claude-plugins-official, includes a file called simple-commands.md with basic slash command patterns for common use cases, and its examples follow this layout. The code review example is saved as `.claude/commands/review.md` and run like this:

```
> /review
```

In the same way, `.claude/commands/security-review.md` is run as `/security-review`, `.claude/commands/git-status.md` as `/git-status`, and `.claude/commands/deploy.md` as `/deploy`. Other examples there cover running tests for a file, generating documentation and comparing two files.